Did the model decline the request? Did the response run into the `max_tokens` limit? If the app returns structured output, did that output follow the format? The runner of a Claude app eval, the script that runs the app against every input, can log an answer to each question for every case, separately from the quality grade. These records are the refusal, `max_tokens` hit and format adherence entries among the eval's side-channel metrics.